**Why the tool runner keeps going where a plain helper reports an error**

On Claude's message threads (beta), a `thread_unsupported_request` error normally reaches the code that called the SDK thread helper. A tool runner that made its own thread behaves differently: it drops `thread` and proceeds, because it uses a setting by default that any helper can be given at creation. The setting is `unsupported_request_behavior` (TypeScript, Java, PHP: `unsupportedRequestBehavior`; Go, C#: `UnsupportedRequestBehavior`) with the value `continue_unthreaded` (Ruby: `:continue_unthreaded`; Java: `CONTINUE_UNTHREADED`; C#: `ContinueUnthreaded`; Go: `BetaMessageThreadUnsupportedRequestBehaviorContinueUnthreaded`).